# Ticket history: one EFS application from request to service

This illustrative ticket comes from a platform whose customers apply to Anthropic for Enterprise Frontier Safeguards (EFS), so the eligibility check, eligibility mark and approval wait of standard onboarding don't apply.

**Opened.** The customer asks for EFS. Our offering is non-promptable, so we first checked which customers we can serve with EFS, and this one qualifies. No links went out before that check.

**Update 1.** The customer already has a user profile, so we created none. We sent them "Apply from a vendor's link."

**Update 2.** They say they're ready and haven't reported linking the user profile for their internal use. We created an enrollment link for it. Had they told us it was already linked, we'd have skipped this.

**Update 3.** The scheduled job retrieved the user profile, and `storage`, `cmek` and `human_review_exemption` are not `active`. Since the response might not show a decline, we asked the customer. They report that Anthropic approved them but they haven't accepted the EFS terms in the Verification Portal. Both are required.

**Update 4.** The terms are accepted and all three features are `active`. We're still serving them as a customer without EFS, which holds until the last step.

**Update 5.** The customer's bucket and key are set up.

**Update 6.** Their user profile ID now goes on every request, which is the final onboarding step.

**Closing note.** The scheduled job stays on. We may use EFS for this customer only while the three features remain `active`. If EFS needs to end, we move their traffic.